A build engineer keeps local copies of files that also live as memories in a store. Before each deployment he wants to know whether a copy is out of date, without fetching every memory's text.

The `anthropic_beta_bedrock_memories` data source in the Anthropic Terraform provider returns `content_sha256` for this. It is the lowercase hex SHA-256 digest of the memory's UTF-8 `content` bytes, 64 characters long. It is always populated, whichever `view` is chosen, so the default `basic` view supplies it even though `content` is `null` there.

The server applies no normalization before hashing. A client can therefore hash its own UTF-8 bytes and get the same value when the content is identical. He uses the comparison as a staleness check. The same locally computed hash also works as the value for a `content_sha256` precondition on update.